An operations manager at an accounting firm is listing the recurring jobs that could be delegated to an AI agent. Her list has the monthly close, the weekly bill run and the setup of new clients, plus a few reports that only her firm prepares. She needs to know which of these a Xero plugin for Claude is meant to handle.

The listing for Meridian Connector for Xero, which delegates client accounting work to Meridian Starter from Claude or Cowork, names four example uses: month-end close, books review, new client onboarding and weekly accounts payable. Three of her items match those examples directly. The four are given as examples and not as a full list, since the listing also says firms can "build checklists for the other deliverables your firm produces." Her firm-specific reports would fall under that route, with a reusable checklist built for each deliverable.